Zoom OAuth error 4700 appears in three forms, according to the OAuth error reference in the Zoom plugin for Claude. With an empty message, the cause varies by API, so the advice is to use the tracking ID to find more information in the logs and contact Zoom. With the message "Token cannot be empty.", the token is missing, and the developer should verify that it is present in the header and that its value is correct. The third form carries an exception message and is a catch-all for unexpected errors, which should be reported to Zoom by code.